# Postmortem: a PHP admin page failed after the SDK upgrade

**Summary.** An internal admin page lists Claude models with a beta header. It stopped loading once the team moved to the PHP SDK version for Claude API version `2026-10-21`.

**Symptom.** The log showed `Error: Unknown named parameter $betas` at this line:

```php
$page = $client->models->list(betas: [$beta]);
```

**Cause.** The non-beta methods `$client->models->list()` and `$client->models->retrieve()` no longer take `betas`. The property is also gone from `Anthropic\Models\ModelRetrieveParams` and `Anthropic\Models\ModelListParams`.

**Fix.** The call moved to the beta namespace, which sends the `anthropic-beta` header:

```php
$page = $client->beta->models->list(betas: [$beta]);
```

**Follow-up findings.**

1. A rendering helper expected `ModelInfo` objects. The beta Models methods return `BetaModelInfo`, so the helper had to accept that type.
2. An older script called `$client->models->retrieve()` with positional arguments. With `betas` removed, `workspaceID` and `requestOptions` each sit one place earlier, in both `retrieve()` and `list()`. The team corrected the order.

**Other services checked.** The same leftover argument behaves differently by language, so the team searched its other repositories.

- Python raises a `TypeError`, and a type checker flags the call. `anthropic.types.ModelListParams` has lost its `betas` key. The replacement is `client.beta.models.list(betas=[beta])`.
- Ruby raises nothing but no longer sets the `anthropic-beta` header, so only a text search found it. `Anthropic::ModelRetrieveParams` and `Anthropic::ModelListParams` have no `betas` field, and the replacement is `client.beta.models.list(betas: [beta])`.